"Is it the grammar tutor or the conversation partner that uses most of our tokens?" The founder of a language-learning app puts the question to her developer, who has been copying numbers from individual sessions into a spreadsheet to work it out.

Both agents run on Claude Managed Agents (beta), and the Claude Console already has the answer. Session usage counts toward the organization's totals on two Console pages:

* **Usage**, at `platform.claude.com/spending/api-usage`
* **Cost**, at `platform.claude.com/spending/cost`

For the split between the two agents, the developer opens the Usage page and sets **Group by** to **Agent**, which shows token usage for each agent. Because sessions are already included in the organization's totals on both pages, their figures shouldn't be added on top a second time.